After bringing up a standby cluster, the operator of a ski resort's lift-maintenance log notices an extra entry under **Certificates** for the tunnel. Mechanics query the log through Claude, over an MCP tunnel in Claude Enterprise, and she had assumed that the new cluster would reuse whatever the first one had.

The extra entry is expected. Each install of the tunnel stack (the copy that runs on one cluster or host) that has a setup token adds a certificate authority (CA) to the tunnel. She gave the standby cluster a setup token, so it contributed its own CA, and that CA counts toward the tunnel's maximum of two. On Helm, setup stores the CA and server certificate in the Secret `mcp-tunnel`. She should not ask an Owner to revoke the unfamiliar CA as cleanup: requests fail immediately on any install that still uses a revoked CA.